**LlamaParse: Document Parsing as Context for Claude**

LlamaParse is a plugin in the Claude marketplace whose tagline is "Turn your documents into agent-ready context for Claude." Once added, it links Claude to the LlamaParse service so that Claude can read documents, search them, and pull structured data out of them. A LlamaParse account is required to use it.

Page layout is one of the problems that the plugin addresses. The LlamaParse listing distinguishes plain text extraction from dedicated layout parsing, and says that pages with complex layouts, such as multiple columns or nested sections, need the second kind of treatment. It names these documents among the cases where LlamaParse is especially helpful.

Two of the service's capabilities determine what form a document's content takes when it reaches Claude. The first is parsing, which converts an entire document into structured markdown, JSON, or HTML that is ready for downstream agentic reasoning, meaning the later steps in which an agent works with the content. The second is extraction. Here a schema defines the information wanted, and LlamaParse pulls only that relevant material from a long document.

On performance, the marketplace listing makes its own claim: LlamaParse helps users achieve "the Pareto frontier in cost and accuracy." A Pareto frontier is the set of options for which one measure cannot improve without the other getting worse. The listing attaches two figures to the claim, saying that users can read documents at 4x lower token costs and up to 5x higher accuracy. The accuracy figure is an upper bound, as the words "up to" indicate.